The orchestrator pattern, in which a frontier Claude model plans and delegates to cheaper workers, loses when the work is one dependent chain or fits in a single context. In those cases it pays for a plan, a handoff and a merge that a single model gets for free. In every such case Anthropic measured, the coordinator's model alone at lower effort came out ahead.